**Q: scArches mapping onto our atlas looks poor. Am I right that when the new data differs a lot from the reference, it's worth training again on both together?**

Yes. The scArches guide in the scvi-tools skill of Anthropic's bio-research plugin lists a query that is too different from the reference as the cause of poor mapping, and it suggests considering retraining with the combined reference and query data. scArches normally fits query data onto a pre-trained model without full retraining. The guide warns that retraining on combined data doesn't preserve the reference exactly, though it may give better results. Here `adata_combined` holds both datasets, with a `dataset` column marking each cell's origin:

```python
scvi.model.SCVI.setup_anndata(
    adata_combined,
    layer="counts",
    batch_key="dataset"
)
new_model = scvi.model.SCVI(adata_combined, n_latent=30)
new_model.train(max_epochs=200)
```